A fitness coaching app's developer wants faster workout plans from the Claude API and dreads being interrupted repeatedly about trade-offs.

`/claude-api latency-optimize` collects restrictions once. After the findings in its first reply, it makes a single call to the `AskUserQuestion` tool with up to four multiple-choice questions, used as written:

- Can cost per task go up?
- How much can quality drop?
- Which latency metric matters most?
- Which requests?

Each question's first option is labelled "(Default)", such as *No extra cost* or *Typical, p50*. Questions that her request already answers, or that the code settles beyond doubt, are left out, and the quality question is skipped when there is no eval. Nothing is asked if she wants documentation only or has gone away. Where the tool isn't available, the workflow states the defaults and carries on.